A quality-only hillclimb is an eval-driven search that tunes a Claude app with score as its sole registered objective. Its risk is a higher bill, because an optimizer pursues exactly what has been registered and nothing more. In one measured search of this kind, cost per deliverable went up by 75%. For cost to be optimized at all, it has to be registered as part of the objective.